**Q: In which cases is Bedrock the right pick over Claude Platform on AWS?**

Choose Claude in Amazon Bedrock if your organization requires FedRAMP High or needs AWS to be the sole data processor. Some organizations in regulated industries have these requirements. Bedrock suits them because it runs entirely on AWS-controlled infrastructure, with AWS as the operating party.

Claude Platform on AWS is set up differently. Anthropic operates it and is the data processor for inference inputs and outputs, while AWS processes billing and identity metadata. Billing through an AWS account therefore doesn't make AWS the sole processor there.